**Q: What gets checked first when a teacher uploads or links an ELA lesson for differentiation?**

Anthropic's `k12-lesson-differentiation` skill, in its English language arts (ELA) reference, tells Claude to get the content before anything else. For an upload, that means reading the file. For a link, it means fetching the URL and reading what comes back. Claude is then to confirm the grade level, the ELA strand (reading, writing, or combined), the standard, the learning objective and the lesson structure, and to identify any text or texts the lesson uses. The checklist is identical for uploaded lessons (Scenario B) and linked lessons (Scenario B2).